**Q: Minimal Y.js setup for a Zoom App?**

The Zoom plugin's Collaborative Apps guide, in Anthropic's knowledge-work-plugins repository, gives one for its CRDT (conflict-free) pattern. Import `yjs` and the `WebrtcProvider` from `y-webrtc`, fetch the meeting UUID from the Zoom SDK, create a `Y.Doc`, and pass the UUID as the room name when you construct the provider:

```javascript
import * as Y from 'yjs';
import { WebrtcProvider } from 'y-webrtc';

const { meetingUUID } = await zoomSdk.getMeetingUUID();
const ydoc = new Y.Doc();
const provider = new WebrtcProvider(meetingUUID, ydoc);
// Changes sync automatically via CRDT
```

Once the provider is set up, changes sync automatically via CRDT. The guide recommends this pattern for concurrent editing of text and drawings.